**`id`, `claude_project_id`, `created_at` and `filename`**

These four string fields appear in the response of Get project document metadata, the Claude API compliance endpoint `GET /v1/compliance/apps/projects/documents/{document_id}/metadata`. `id` is the project document's identifier, given as a tagged ID. `claude_project_id` names the project that the document belongs to. `created_at` is the timestamp of the document's creation in date-time format, for example `2019-12-27T18:11:19.117Z`. `filename` is the document's filename.